**I keep mixing up Zoom Apps and the Meeting SDK. Is that just me, or is it a known trap?**

It is common enough that the partner-built Zoom plugin in Anthropic's knowledge-work-plugins GitHub repository covers it directly. The plugin's Zoom Apps SDK skill, `zoom-apps-sdk`, includes a concept page titled "Zoom Apps vs Meeting SDK (Common Confusion)". That page describes a pattern seen in forums: developers try to use Meeting SDK concepts inside Zoom Apps, or they go the other way and bring Zoom Apps concepts to the Meeting SDK. The two serve different goals. A Zoom App is a web app that runs inside the Zoom client, while the Meeting SDK embeds the Zoom meeting experience in your own app, outside the Zoom client.